**No Anthropic SDK in the Java stack: who adds the trace headers?**

The application does. When Java code reaches the Claude API through raw HTTP or a different client, linking API spans to its own OpenTelemetry traces requires the active span's trace context to be written into the request headers. One statement on the request builder handles this, using the `inject` method of `W3CTraceContextPropagator`:

```java
W3CTraceContextPropagator.getInstance()
    .inject(Context.current(), requestBuilder, HttpRequest.Builder::header);
```